**Q: What does the pull request template in anthropics/claude-code-playground ask me to fill in?**

A: The template lives at `.github/pull_request_template.md` in Anthropic's GitHub repository anthropics/claude-code-playground, and it has three sections. Summary asks what the pull request adds or changes, in a sentence or two. Directory asks which directory the entry lives in, with `claude-code/hooks/<name>/` given as the example. Pre-flight is a list of seven checkboxes to tick, and it points to `_template/PREFLIGHT.md` for the full checklist. The repository is maintained by the Anthropic DevRel team, and its README says that outside contributions aren't accepted yet: issues and pull requests from outside Anthropic may be closed without review.